Half of the work was done when the on-call engineer at a veterinary-clinic scheduling company took over. The server of their self-hosted Claude Managed Agents deployment on Kubernetes already knew about the proxy that keeps secrets out of sandboxes, but the sandboxes did not yet point at it.

That proxy is the egress gateway, `cma-egress`, and its sandbox side is set in `cma-values.yaml`. The engineer changes `egress.mode` to `gateway`, adds a `gateway` block, and keeps the file's other `egress` values:

```yaml
egress:
  mode: gateway
  gateway:
    serviceIP: 34.118.224.53
    serverService: cma-server
    serverEgressService: cma-server-egress
    apiServerCIDRs:
      - 203.0.113.10/32
```

`serviceIP` is the IPv4 address in the cluster's Service range that was chosen for the gateway. The two Service names come from `kubectl -n cma-server get svc`, and the names above are those of a new install. `apiServerCIDRs` holds the cluster's API endpoint.